**Capping the turns of a session that loads a plugin**

An application that loads a plugin through the Claude Agent SDK can also limit how many turns the query may take, for example to 3. The limit goes in the same configuration as the `plugins` list. Its name follows the language: Python's `ClaudeAgentOptions` takes the snake_case `max_turns`, and the TypeScript `options` object takes the camelCase `maxTurns`.

```python
ClaudeAgentOptions(
    plugins=[{"type": "local", "path": "./plugins/my-plugin"}],
    max_turns=3,
)
```

```typescript
query({
  prompt: "What custom commands do you have available?",
  options: {
    plugins: [{ type: "local", path: "./plugins/my-plugin" }],
    maxTurns: 3
  }
});
```